**Letter to the engineer taking over our data-pipeline agent**

Welcome aboard. Your first job is the switch to Claude Fable 5.2, and most of it is reading. Anthropic's testing found that some instructions and interventions built for earlier models raised cost, had side effects, or simply stopped working, so our prompts and harness need a review before the move.

Begin with delegation. Lines telling the model to hand work to subagents can live in the system prompt, in skills, and in agent files. Read all three. If your test runs show Claude Fable 5.2 delegating too much, cut the lines that we no longer need.

Next come the memory files, notes, and instruction files. They gather cautions as time passes, and the model may have authored some itself. Delete a warning once its reason is gone. Where a rule is absolute, restate it with its scope and the reason behind it. Should the system already be stuck, think about restarting it with slimmer memory and notes.

Last is the handoff that the analysts read each morning. They never see the agent's tool calls or the files it opened, so the handoff has to make sense with nothing else beside it. Anthropic supplies a system prompt block for this, which begins:

```text
# Communicating clearly
Write for an intelligent but low-context reader. The person reading has not seen your tool calls, your reasoning or the files you opened, and may be switching in from other work.
```

Tailor the full block to our analysts and product. You may want to add a length instruction or request particular details, such as which tables changed. Apply system prompt changes to new conversations only, because resuming a stored conversation with a changed `system` can fail with a 400 error.